`ant beta:vaults:credentials update` is the `ant` CLI call that the road trip planner quickstart (anthropics/claude-quickstarts) uses to change a live vault credential's `injection_location`, the field controlling where a placeholder may be swapped for the real secret. It needs no secret rotation and no redeploy. The vault ID is read from `claude-lock.json`, and the credential ID is found by listing the vault's credentials and filtering on `.auth.secret_name`:

```bash
vault=$(jq -r '.resources["./vaults/roadtrip-planner.yaml"].id' claude-lock.json)
nps=$(ant beta:vaults:credentials list --vault-id "$vault" --format jsonl | jq -r 'select(.auth.secret_name == "NATIONAL_PARK_SERVICE_API_KEY").id')
ant beta:vaults:credentials update \
  --vault-id "$vault" \
  --credential-id "$nps" \
  --auth '{type: environment_variable, injection_location: {header: false, body: true}}'
```